Whether the user names the acquirer decides how one part of an acquisition-target profile is written under S&P Global's tear-sheet skill (anthropics/financial-services). With a named buyer, Claude fits the reasoning to that company. Without one, the text stays generic but must remain analytical. In both cases Claude is asked to join the target's relationship data to its business overview to find connections. The part governed by this rule is Strategic Fit Analysis in the Corporate Development tear sheet.